**Q: I'm reviewing a pull request that blocks long-term Amazon Bedrock bearer tokens. It has two nearly identical Deny statements. Is one redundant?**

Keep both. A bearer token, which AWS calls an Amazon Bedrock API key, works on two endpoints: `bedrock-mantle` (Claude's Messages API) and `bedrock-runtime` (`InvokeModel` and `Converse`). Each endpoint defines its own IAM action and condition key, so each needs its own Deny statement.

| Endpoint | Action to deny | Condition key |
| --- | --- | --- |
| `bedrock-mantle` | `bedrock-mantle:CallWithBearerToken` | `bedrock-mantle:bearerTokenType` |
| `bedrock-runtime` | `bedrock:CallWithBearerToken` | `bedrock:bearerTokenType` |

Check the pull request's description as well. The policy stops long-term tokens from being used, and it leaves generating them untouched. Generation is controlled by separate policies.